A supply-chain analyst has saved an industry report as a PDF and bookmarked two articles. He suspects there are several professional posts in this reading, but he has not worked out the topics.

The `brainstorm-linkedin` skill in TechWolf's Content Studio plugin generates LinkedIn post ideas from external sources: files, URLs and research. It is meant for cases where the user provides material, such as PDFs, URLs or articles, to brainstorm topics. He would supply the report and the two links and ask for ideas. There is a stated limit: the skill is "NOT for writing or developing drafts." Once he picks an idea, the drafting belongs to `write-linkedin-post`, the plugin's skill for writing, drafting, developing and editing LinkedIn posts.